A data engineer named Tomasz feeds Claude's answers directly into a pipeline that expects either Python, JSON, or a regular expression. He wants his prompt tests to flag two separate problems: answers wrapped in explanatory sentences, and answers that are broken as code. He isn't sure what an automated check should be responsible for.

Code-based grading in a prompt evaluation is defined around those two problems. The code grader, a programmatic check applied to each output, evaluates two main criteria. The first is format compliance: the output contains only the requested format, whether Python, JSON, or regex, with no explanations. The second is valid syntax: the output can actually be parsed or compiled successfully. Tomasz can therefore assign both of his concerns to the code grader and run it on every test case in his dataset.